**How to set up a development environment for the Anthropic SDK for Rust**

The Anthropic SDK for Rust, kept in the GitHub repository anthropics/anthropic-sdk-rust, gives Rust applications access to the Claude API. Working on the SDK itself takes a few installed tools and a handful of scripts from the repository.

**Step 1: install the prerequisites.** Development needs Rust 1.94.1 or later and a C compiler. Linux machines have two further requirements, pkg-config and the OpenSSL headers. On Debian and Ubuntu these come from the packages `pkg-config` and `libssl-dev`. Node.js is needed as well if you intend to run the tests.

**Step 2: bootstrap and build.** The setup consists of two commands, with the bootstrap script first:

```sh
./scripts/bootstrap
cargo build
```

**Step 3: run the tests.** One script runs them, and this is the step that depends on Node.js:

```sh
./scripts/test
```

**Step 4: format and lint before submitting.** The project formats its code with rustfmt and lints it with Clippy. Each job has its own script, and the contributing guide tells contributors to run both before they submit a change:

```sh
./scripts/format
./scripts/lint
```

In total, the repository's `scripts` directory supplies four commands for this workflow: `bootstrap` for setup, `test` for the tests, `format` for formatting and `lint` for linting. The build is the one step that uses `cargo` directly.